Communicating with an AI has three aspects in the AI Fluency Framework, and they are product, process and performance. The competency that covers them is called Description. Students meet it in AI Fluency for Students on Claude Academy as one part of the 4D Framework, where it pairs with Discernment, the critical evaluation competency, in a continuous feedback loop.